The report produced by the `tres-asset-balance-validation` skill, which belongs to the TRES Finance plugin for Claude Code and compares TRES wallet balances with DeBank, shows fiat values in parentheses. One appears next to every token amount, as in `846,492.356 ($17,562.21)`, and one next to every delta percentage, as in `5.33% ($81.21)`. The format is `($X,XXX.XX)`, always with 2 decimal places and comma-separated thousands. When a fiat value is null or missing, it is left out entirely.